Greeting-card verses, two thousand of them, are ready after a stationery company's bulk Claude job. The developer needs each verse as a plain Go string for the print layout, yet no string field sits at the top of a result.

With the Message Batches API on Claude Platform, the words are nested a few levels down. A request that succeeded appears in the Go SDK as an `anthropic.MessageBatchSucceededResult`, and Claude's response is in `r.Message`. Its `Content` is a list of blocks. Calling `block.AsAny()` and asserting `anthropic.TextBlock` picks out the text blocks, whose `Text` field has the words, while the `ok` check skips blocks of other types.

```go
result := stream.Current()
switch r := result.Result.AsAny().(type) {
case anthropic.MessageBatchSucceededResult:
    for _, block := range r.Message.Content {
        if text, ok := block.AsAny().(anthropic.TextBlock); ok {
            verses[result.CustomID] += text.Text
        }
    }
}
```

`stream` comes from `client.Messages.Batches.ResultsStreaming`, and `verses` is a `map[string]string` keyed by card.